**The Task tool's `mode` parameter**

`mode` was a parameter of the Task tool in Claude Code, Anthropic's agentic coding tool. Version 2.1.212 deprecated it, and from that release the parameter is ignored, so supplying it has no effect. By default, subagents instead inherit the permission mode of their parent session, the session from which they were spawned.